**Three working scripts, three different token totals**

A small job such as converting a CSV file to JSON should get done in Claude Code whether the model spends few resources or many. Repeat that prompt in three fresh sessions on the same model and each should deliver a converter that works, while the session token totals should be smallest in the first run and largest in the last. The setting that changes between those runs, from low to the model's default to max, is the effort level.